Answering a waiting call too early can cost you scripts in Claude Managed Agents with async tools (beta). If the server has paused a thread's scripts because of a large amount of unread output, those scripts are ended as soon as that thread has no call running and none waiting on you. To keep them, raise the budget or remove it first, ahead of any result for that thread's open calls, your own answer included. This rule applies when the session has reached the cap of its session budget.